A short CSS rule on `#zmmtg-root`, the main meeting container in Zoom Meeting SDK Web Client View, brings the Zoom UI above the layout of a React or Next single-page app. The `zoom-meeting-sdk-web-client-view` skill in the partner-built Zoom plugin supplies it for the case where the meeting renders behind the app. It sets fixed positioning, an inset of 0 and a `z-index` of 9999, each marked `!important`.

```css
#zmmtg-root {
  position: fixed !important;
  inset: 0 !important;
  z-index: 9999 !important;
}
```